# When the organization setting and a custom role disagree

At an engineering firm on a Claude Enterprise plan, with Chat and Cowork still shown as separate options, the owner, Hana, wants designers to stop confirming the same connected-tool action in each Cowork task. She turns on the organization-wide switch, but one group whose members hold a tightly limited custom role still cannot skip approvals.

The switch is **Allow "Always allow" for connector tools** in **Organization settings > Capabilities**, which controls whether members can skip per-task approval for connector tools that can make changes. On Enterprise plans, it works alongside custom role grants, and the most restrictive layer wins. Turning the setting on therefore doesn't override a stricter role grant, and a generous role grant doesn't override the setting while it is off. Hana should review that group's custom role grants together with the organization setting.